**Rewording my prompt hasn't fixed it: answers about crowded plots still skip the fine print. What else can I try?**

*I send Claude Fable 5.1 financial charts full of tiny labels, and I've rewritten the question four times.*

Change the tooling rather than the wording. On complex visual inputs such as dense charts, Claude Fable 5.1 does its best work when it can go back and forth: analyze the image, crop into an area, visually verify what it read there, and repeat. The recommended fix for missed detail is therefore to give the model tools to crop and zoom. The fullest version is an agent with a container that holds the raw images. A lone cropping tool, which returns an enlarged region of the picture, also helps.